A translation bureau runs a self-hosted Claude Managed Agents server with Docker Compose on one virtual machine. No process there refreshes Vault tokens, and no Kubernetes service account exists. The HashiCorp Vault administrator has handed the developer a role ID and a secret ID.

Those two values belong to the `approle` login method, available with `secret_store.type: hashicorp_vault`. It has two required settings. `secret_store.approle.role_id` (`CMA_SECRET_STORE__APPROLE__ROLE_ID`) is the ID of the AppRole role that the server logs in as. `secret_store.approle.secret_id_file` (`CMA_SECRET_STORE__APPROLE__SECRET_ID_FILE`) is the path of a file that holds the role's `secret_id`.

In `compose.config.yaml`:

```yaml
secret_store:
  type: hashicorp_vault
  prefix: translation/
  address: https://vault.example.com
  approle:
    role_id: your-role-id
    secret_id_file: /run/secrets/vault-secret-id
```

If Vault mounts AppRole somewhere else, set `secret_store.approle.mount_path`, whose default is `approle`. Only one login method may be configured, so leave out `token_file` and `kubernetes`.